A logistics company runs two things on Claude Platform. One is a dispatcher assistant that calls the Messages API directly. The other is an agent on Managed Agents that writes route reports. The team wants both to produce text more quickly and had assumed the quicker setting would switch on by itself.

Fast mode, which delivers up to 2.5x higher output tokens per second at premium pricing, is opt-in. The value is `speed: "fast"` in both products, but its location differs. For the dispatcher assistant, the setting goes on the Messages API request itself. For the report-writing agent, Managed Agents takes `speed: "fast"` on the agent's model object. Each product also needs a model that has fast mode on its platform, such as Claude Opus 5.5, and some models need the `fast-mode-2026-02-01` beta header in Messages API requests.